**A tour of the Claude Slides editing controls**

When Claude Slides builds a deck, it opens beside the conversation with Claude. This tour covers the controls you use directly on the deck.

**The slide.** Anyone used to PowerPoint or Keynote will recognize the gestures. A click selects an item, a double-click on text lets you retype it, and dragging moves or resizes it.

**The toolbar.** New text, images, tables and shapes are added from here.

**Properties.** Select something and Properties shows its settings, such as font and color. To recolor a heading, click it and look here.

**The slide thumbnails.** These manage the deck's sequence: add a slide, reorder slides, or duplicate one.

**Skip slide.** This option leaves a slide out when you present or download, without deleting it. It suits a slide that you want to keep for later but not show this time.

**Comments.** A comment hands one part of a slide to Claude. The sequence is:

1. Turn on comments.
2. Click the chart or text you want changed.
3. Write your request.
4. Keep Send to Claude checked and post the comment.

Claude makes the change and answers in the comment thread. Sending a comment to Claude takes edit access to the deck, so a person without edit access cannot have Claude change a slide this way.

As a practice run, duplicate a slide from its thumbnail, retype the copy's title by double-clicking it, post a comment asking Claude to shorten its text, and mark the original with Skip slide.